**`tool_result`-only messages**

`tool_result` blocks are the only content that a `user` message may carry on the Claude Messages API while any of three things is unfinished: a server tool call, an MCP connector call, or a run of Claude's code under programmatic tool calling. In an async tools application, where people often keep chatting during slow work, this means storing the user's text for now. Send it after a response arrives that leaves none of those three kinds of work unfinished.